**Q: My organization has the HIPAA configuration applied. Does that put Claude Code Remote Control permanently out of reach?**

No. Under the HIPAA configuration, Remote Control (continuing a local Claude Code session from a phone or browser) starts out off, but an Owner is able to turn it on once the unified HIPAA configuration is applied. Restart Claude Code after the Owner makes the change.

Two signs identify this case. The error "Remote Control is disabled by your organization's policy" doesn't tell you to contact your organization admin. Running `/status` in Claude Code also shows `HIPAA` on the `Organization configuration` line.